**Briefing: Rippit for sales, marketing, product and CX teams**

*What it is.* Rippit is a plugin available on the Claude marketplace. It supplies Claude with a data platform for loading and storing large datasets and running bulk AI analysis on them, and every row gets read.

*Who uses it.* Rippit's listing says that sales, marketing, product and CX (customer experience) teams use it with Claude. The purposes it gives for these teams are to:

- catch risk early
- identify product bugs impacting key customers
- influence roadmap decisions
- track competitor moves
- understand what customers are saying in their own words

These uses are Rippit's own description of how teams work with the plugin.

*From text to columns.* Tickets, calls and documents are unstructured text. Claude can use Rippit to create AI tables, which read each record and convert that text into structured columns.

*From columns to answers.* Claude can aggregate, pivot and filter results in Rippit across millions of rows. A product team looking for bugs that affect key customers could, for example, ask Claude to build an AI table from its tickets and then filter and aggregate the results.

*Taking results elsewhere.* Claude can also enrich Rippit worksheets and export them, so that a team can use the results in its other tools.